Shoppers typing into a hardware store's search box wait on Claude Sonnet 5 to turn phrases like "thing for hanging heavy mirror" into product keywords. The job is easy, it runs constantly, and both the delay and the bill are higher than the owner likes.

Claude's effort parameter governs how many tokens go into a response, and Claude Sonnet 5 defaults to `high` on the Claude API. For simple or speed-sensitive tasks, `low` can significantly reduce response time and cost. In Python:

```python
import anthropic

client = anthropic.Anthropic()
response = client.messages.create(
    model="claude-sonnet-5",
    max_tokens=4096,
    messages=[{"role": "user", "content": "Search keywords for: thing for hanging heavy mirror"}],
    output_config={"effort": "low"},
)
```

Lower levels give up some capability in exchange for speed and price, so the owner should check a batch of real queries at `low` before switching it on for shoppers.